**Session-limited operator tokens in Linked billing**

A session-limited token is a token of an app's operator service account that is restricted to one session. In Linked billing, a beta feature of Claude Platform OAuth, such a token is not accepted for managing customers. Checking a customer's status with `GET /v1/user_profiles/{id}` returns `403`, and calling `POST /v1/user_profiles/{id}/unlink` returns `403` as well, even though the token belongs to the correct account for the app in `oauth_app_id`.